**Which IDs identify a memory version on Amazon Bedrock**

Fetching one recorded change to a memory through the beta Claude API on Amazon Bedrock takes two identifiers: one for the store that holds the record and one for the record itself. A store ID looks like `memstore_01Wf3kQ8tZxB2mVr7HcJ4aNd` and goes in the string path parameter `memory_store_id`. A version ID looks like `memver_011CZkZBJq5dWxk9fVLNcPht` and goes in the string path parameter `memory_version_id`. With both filled in, a Retrieve a Memory Version request reads:

```
GET /anthropic/v1/memory_stores/memstore_01Wf3kQ8tZxB2mVr7HcJ4aNd/memory_versions/memver_011CZkZBJq5dWxk9fVLNcPht
```